An astronomy club's observing-guide site writes its nightly sky notes with whichever Claude model a volunteer last configured. The club wants every note to keep the mark that shows it as AI-generated, and nobody remembers which models need special care.

That mark is Anthropic's text watermark, carried by text from supported Claude models. Its sampling guidance covers six models:

- Opus: Claude Opus 4.6, Claude Opus 4.5, and Claude Opus 3 (model access on request)
- Sonnet: Claude Sonnet 4.6 and Claude Sonnet 4.5
- Haiku: Claude Haiku 4.5

When output from any of these six must be watermarked, the request should leave out the sampling parameters `temperature`, `top_p`, and `top_k`. A non-default value for any one of them means the text might not carry the watermark. The volunteer matches each configured model against the list and deletes those three fields from its requests.